**Q: Our self-hosted runner picks up the Claude Code session, and then Claude never replies to the first message. Should I raise the runner's timeouts?**

Longer timeouts on the runner won't fix this. In Claude Code self-hosted environments (public beta on Team and Enterprise plans), a runner is the process you deploy inside your network to run cloud sessions. If your runners reach `api.anthropic.com` through a proxy, look at how that proxy handles the session's `/worker/events/stream` response. Configure the proxy to pass that response through as it arrives. This advice applies to the specific symptom where pickup succeeds but Claude gives no answer to the session's first message, and where a proxy sits between the runner and `api.anthropic.com`.